# Handoff conversation: inheriting the Claude Tag Bundle scripts

Priya was taking over the scripts that manage Bundles through the Claude Tag API, which is in beta for Claude Enterprise organizations only. Marco started with the term itself: a Bundle is a named set of access, including connectors, repositories, plugins, credentials and domains, that is attached to Slack channels or workspaces for Claude to use.

**Priya:** My first idea was a backup job that exports each Bundle, credentials included.

**Marco:** The secrets can't be part of it. No endpoint in the API returns a credential's secret.

**Priya:** Then I'll start on the cleanup job. It should detach everything from channels that we no longer use, including the old incident channel.

**Marco:** Check whether an on-call setup manages that channel. If it does, the API can't change the attachments there, and the same goes for a workspace that the setup manages. The API also can't attach or detach the on-call setup's Bundle itself.

**Priya:** For the ordinary channels, does one detach end Claude's access?

**Marco:** Only when that was the last attachment reaching the channel. A detach removes a single attachment, and Claude keeps the access through any other, such as one on the channel's workspace. Sessions that are already running might also keep the Bundle's plugins and instructions.

**Priya:** The partner team wants to share our support channel with their workspace next month.

**Marco:** Put that on your review list. Sharing a channel with another workspace changes which Bundles apply in it, so recheck what the scripts assume about that channel.